A two-person team publishes a third-party Model Context Protocol (MCP) server for tracking shipments. Users keep writing in with the same two questions: which entry in their client belongs to this server, and where the manual is.

MCP proposal SEP-973 (created 2025-07-15, status Final) addressed both needs by adding two optional fields to the `Implementation` schema, the object that describes an MCP implementation. The `icons` field gives clients images for visually identifying third-party implementations, and `websiteUrl` lets clients link directly to their documentation:

```typescript
icons?: Icon[];
websiteUrl?: string;
```

The team fills `icons` with its logo and points `websiteUrl` at its documentation site. SEP-973 records the design as accepted and omits later changes, so the team confirms the exact requirements in the current MCP specification and its changelog before shipping.